**If my bucket is rejected for Transcripts, do my other changes still save?**

*Claude Platform, Enterprise Frontier Safeguards. Second question: a coworker's Data retention page doesn't list **Safety Case and Transcript storage** at all.*

No, nothing from that save is applied. When you save a bucket under **Safety Case and Transcript storage** on a workspace's Data retention page in the Claude Console, Anthropic verifies that the bucket is set up for Transcripts and Safety Cases. A refusal halts the entire save, so fix the bucket problem before saving again.

As for the missing setting, have your coworker confirm that the **Enterprise Frontier Safeguards** card is selected on that page. If the card is selected and the setting is still absent, contact your Anthropic account team. Enterprise Frontier Safeguards (EFS) is in beta.